# Design note: shipping an internal tool as a Claude desktop extension

**Goal.** Give members of a Team or Enterprise organization a custom integration between the Claude desktop app and an internal tool.

**Approach.** Package the integration as a desktop extension, which is a local Model Context Protocol (MCP) server bundled with MCPB (MCP Bundles) that runs on each member's device inside Claude Desktop.

**Authoring sequence.** The work has four stages, in this order:

1. Build the MCP server.
2. Bundle it with MCPB, which is documented at https://github.com/modelcontextprotocol/mcpb.
3. Test the extension locally.
4. Deploy it to the organization.

**Distribution.** Team and Enterprise plans let an organization upload desktop extensions that it has made. The same plans let the organization limit which extensions its members can install. Members must be signed in to claude.ai in the desktop app to install an extension.

**Access model.** The extension runs locally under the permissions of the person using it. Whatever that person cannot access, the extension cannot access either, so two members with different permissions give the same extension different reach.

**Data flow.** Nothing is transmitted unless the extension is explicitly designed to transmit it. Any outbound data is therefore a choice that the author builds into the extension.

**Oversight.** Administrators can revoke a desktop extension. Full audit capability is available to Enterprise organizations, so an organization that needs it should note which plan it is on.